Months ago, Tomás routed his coding assistant through a team gateway as an experiment, and he can't remember whether he undid it. His employer, a medical billing company on Claude Enterprise, is about to apply the HIPAA configuration, an organization setting for companies that handle protected health information and have a Business Associate Agreement with Anthropic.

He can find out by running `claude`, entering `/status`, and looking at the **Status** tab for two lines:

- `API provider` appears only when the session uses a cloud provider or a Claude apps gateway.
- `Anthropic base URL` appears only when `ANTHROPIC_BASE_URL` is set.

Either line means the connection isn't eligible for the HIPAA configuration, which needs a Claude Enterprise sign-in and a direct connection to the Claude API. Claude Code keeps working on such a connection, but it doesn't apply the configuration.